# Fund Lookups With and Without AngelList MCP

AngelList's listing in the Claude marketplace presents AngelList MCP, which underlies the AngelList plugin for Claude, as a change in how fund managers retrieve information. It starts from a complaint: managers spend too much time on lookups that should be instant. The examples it gives are capital call status, LP holdings, valuations and documents, where an LP is a limited partner in the fund.

The contrasts below are all as AngelList's listing describes them.

| Topic | Earlier practice | With AngelList MCP |
|---|---|---|
| Lookups | They take too much of a manager's time | LP questions get answered on the spot |
| Workflows | They used to take an email chain | They are handled in a single prompt |
| Financials | They refresh once a quarter | They refresh daily |

The third row bears on decisions as well as speed. With a daily refresh, the listing says, investment decisions get made on current numbers.

## Checking an answer

Verification is the other part of AngelList's description. Each answer, according to the listing, comes with a path back to its source, and a user who wants to confirm it can ask for the underlying document. The listing's phrase is "ask for the underlying document to verify on your terms."

Two of the plugin's tools are named for documents: `get_document` and `download_document`.